Fine-grained access on Claude Platform comes from matching a person's task in each workspace to a role there. Someone who needs only the playground fits Workspace User. A person who creates and manages API keys and calls the API fits Workspace Developer, or Workspace Limited Developer when some Claude Console limits should apply. Managing settings and members calls for Workspace Admin, and viewing billing information corresponds to Workspace Billing. One member may hold different roles across workspaces.